Before switching her restaurant menu-costing agent from `claude-opus-4-8` to `claude-haiku-5-5`, a developer wonders whether the reasoning Claude did before looking up ingredient prices will still be present when those prices come back.

It will. In a Claude API tool loop, thinking from earlier requests of the same assistant turn remains in the context on every model. The turn covers the whole loop, from the user's question through each tool result to Claude's full response.

```text
User:      What does the risotto cost per plate?
Assistant: [thinking] [tool_use: get_prices]
User:      [tool_result: price list]
Assistant: [thinking] [text: cost per plate]
```

The first `thinking` block is in context for the second request. Her code must return the assistant message whole, keeping every `thinking` and `redacted_thinking` block in its original order. Editing, reordering or dropping some blocks of a run gives a 400 error. This retained thinking is billed as input.